The Google Docs, Sheets, and Slides connectors are beta features that let Claude create and edit a user's Google files from the chat. Anthropic announced them as new on October 6, 2026, alongside the public beta of the Claude for Google Workspace add-on. One condition applies on Team and Enterprise plans: an Owner has to enable the connectors first.